Invitations rarely contain everything. Hana, who writes tools for a property management office, sees emails that give a time but no place, or a topic but no attendee names. She needs an extraction format that tolerates gaps. The Meeting Request Extractor, a TypeScript listener in the Claude Agent SDK email agent demo that runs on received emails, passes this JSON Schema to `context.callAgent`, the method that asks Claude for a structured response:

```typescript
schema: {
  type: "object",
  properties: {
    isMeetingRequest: { type: "boolean" },
    title: { type: "string" },
    date: { type: "string" },
    time: { type: "string" },
    duration: { type: "string" },
    location: { type: "string" },
    attendees: {
      type: "array",
      items: { type: "string" }
    },
    agenda: { type: "string" }
  },
  required: ["isMeetingRequest"]
}
```

Only the boolean `isMeetingRequest` is required. The six string fields and the `attendees` string array may be missing from the result, so Hana's code has to check each one before using it.